Building a settings screen for an AI workspace app, Viktor wants to show users what each newly connected service offers before they try anything. For now he keeps a hand-edited list of features per service, and it keeps drifting out of date.

Model Context Protocol (MCP) version `2026-07-28` provides `server/discover` for this. When a client sends that request, the server responds with its supported versions and its capabilities, meaning the features it declares, such as tool support, resource subscriptions and prompt templates. Viktor's client can call `server/discover` before any other request and fill the settings screen from the answer. The call is optional: clients may use it for up-front capability discovery, but a client that has no need for it can go straight to its other requests.